**Troubleshooting: off-task replies from a non-promptable Claude offering**

**Symptom.** Your product is built on Claude and classified as non-promptable, meaning it relies on limits the product enforces. Monitoring shows replies that go past those limits. Watching for such replies is one of the guardrails that keep a limit working, so the alert is doing its job.

**Possible cause: an unguarded route.** Check whether the requests came through a path that skips the limit. A typical case is a restriction built into the web app but missing from your API. An offering with that kind of workaround might still be promptable.

**Possible cause: hidden instructions.** Look at what Claude read for those requests. A file, a transcript or a web page can contain instructions, a problem known as indirect prompt injection. Apply Anthropic's guidance on it, and disconnect any tool or data that the task does not need.

**Possible cause: incomplete screening.** Confirm that a lightweight model checks both sides of the exchange: the customer's request and Claude's reply. Whatever falls outside the task should be declined. If only requests are screened, add the reply check.

**Possible cause: persistent probing.** See whether the same people appear again and again in the flagged traffic. Throttle or block those who repeatedly try to get around the limit.

**If the fix will take a while.** A gap that you cannot close promptly changes how you handle the offering. Treat it as promptable, and meet the requirements that Anthropic lists for promptable offerings.